**Q: We're about to switch our Enterprise org over to Chat and Cowork unified. What happens to the memory Claude has already built up? Does the old copy just sit there forever?**

Don't count on the old copy staying. After the move to the new unified Claude experience, which combines chat and Cowork in one conversation and appears in Enterprise admin settings as Chat and Cowork unified, memory is moved to a new memory system.

The old memory may be deleted 14 days later. It may also be deleted sooner than that if it is past your data retention period.